**A mod's value resets when the module reloads**

A counter or other value declared at the top level of a Claude Code mod's module returns to its initial value whenever the module reloads. That is expected behavior, since every reload initializes module-level variables afresh. The mod keeps running, but what it had stored in such a variable is gone. To keep the value through reloads, move it out of the module-level variable and hold it in `$.state` or `$.store`.